An analyst's overnight script, which summarizes supplier contracts with the Claude API, catches every exception and tries again. Last night it kept resending one malformed request that the API rejected each time.

The Claude Cookbook's latency notebook shows a narrower retry pattern for the Python SDK. Only three exception types qualify: `anthropic.APIStatusError`, `anthropic.APIConnectionError` and `httpx2.TransportError`. Anything else is raised at once. A request that the API rejects with a status code from 400 to 428 is never retried. Status codes of 429 and above are retried, and so are connection errors, which the check treats as 500 when there is no `status_code`. The code waits 10 seconds between tries and makes three tries at most.

```python
for tries_left in (2, 1, 0):
    try:
        with client.messages.stream(**request) as stream:
            message = stream.get_final_message()
        break
    except Exception as e:
        retry = (anthropic.APIStatusError, anthropic.APIConnectionError, httpx2.TransportError)
        if not isinstance(e, retry):
            raise
        if not tries_left or 400 <= getattr(e, "status_code", 500) < 429:
            raise
        time.sleep(10)
```